Every time a new AI capability appears, Tomás has to rework much of his company's agent code, because prompts and tools are tangled together inside each agent. He wants a structure that can absorb change.

Anthropic's guide "Building effective AI agents" recommends modular design, since new capabilities and features emerge regularly and an agent should be able to evolve without a radical redesign of its infrastructure. It offers a composition pattern as one way to get there:

- Prompts live in centralized configuration files or libraries.
- Tools are built as discrete, reusable modules.
- Agents are defined when needed, and each one uses only the tools or resources that its assigned task requires.

Tomás would pull his prompts into shared configuration, split out each tool, and then assemble agents from those parts. The guide puts the goal this way: "Your architecture should bend with progress, not break under it."